A company that combines Legacy Zero Data Retention with a Business Associate Agreement with Anthropic should avoid declaring its existing organization free of protected health information. That holds for both channels, Anthropic's Verification Portal and the account team. The correct route for this company is a new organization, where it uses the beta Enterprise Frontier Safeguards (EFS) program.